When a marketplace entry in Claude Code pins a zip-distributed plugin with a `sha256` value on its `archive` source, the downloaded file has to match that digest. A mismatch can come from a wrong digest in the entry, a file that changed after pinning, or a URL serving a different file. Claude Code then refuses the install and leaves the plugin cache untouched. The message shows the expected and actual digests, says `The archive was not installed.`, and begins with `Plugin archive integrity check failed`.